A market researcher named Ingrid runs an agent that launches many short-lived helpers, each making only a call or two. Her traffic report shows more requests asking what tools exist than requests doing real work.

Model Context Protocol (MCP) proposal SEP-2567 (created 2026-03-11, Final) traces this to sessions. Any server might return a different `tools/list` result per session, and the client cannot know in advance which servers do. It must therefore make `O(subagents × servers)` calls: every subagent asks every server, every time, even if the tools have not changed since the orchestrator first connected. With 40 subagents and 5 servers, that is 200 list calls. For many short-lived subagents, this overhead can exceed the protocol traffic of the tool calls themselves.

The proposal's remedy is removing sessions. The orchestrator then fetches each list once and its subagents reuse the cached result.